**Who decides how a cited document is split?**

When Claude answers questions about a document through the Claude API with citations enabled, the text has to be divided into citable pieces. For raw text sent as a plain text document, that division is automatic and happens at sentence boundaries. A developer who wants to decide the granularity personally, with full control over what a citation covers, sends the material as a custom content document. That is the document type whose source has `"type": "content"`.